**An upgrade checklist: prompt text versus effort value**

An upgrade often brings two things along from the old configuration: the prompt text and a chosen effort value, the setting for how much the model thinks. On a move from Claude Opus 4.8 to Claude Opus 5, the two deserve different treatment. The prompts can be expected to work well as they are. The inherited effort default should not simply be assumed to fit. Run the application's own evals again across effort levels, a step called an effort sweep, and choose from those results.